**A long prompt with a small input count**

A request to the Claude API carries a large cached document, yet the input token figure in the response looks far smaller than the document. The tokens are not missing. Whatever the prompt cache served is counted under `response.usage.cache_read_input_tokens` and priced lower, with the rate depending on the model. The small figure is the uncached remainder charged at full price, which the TypeScript SDK exposes as `response.usage.input_tokens`:

```typescript
const uncached = response.usage.input_tokens;
const fromCache = response.usage.cache_read_input_tokens;
```